Traditional fine-tuning asks developers to craft training examples by hand and to keep adjusting parameters. On December 3, 2024, Anthropic described an alternative that automates the entire process. Synthetic training data is generated from Claude 3.5 Sonnet, Claude 3 Haiku is trained and evaluated, and the final distilled model is hosted for inference. These three steps are carried out by Amazon Bedrock Model Distillation, which was then in preview for Claude 3 Haiku.